A research technician has a folder of instrument exports and wants to upload them into a Snowflake stage using the same HTTP calls his script already uses for queries.

That route is closed. The Snowflake SQL API v2 reference in the snowflake-api skill of Anthropic's claude-tag-plugins repository lists `PUT` and `GET`, the SQL statements for stage file transfer, as unsupported: they do not work through the SQL API. This `GET` is the SQL statement, not the HTTP `GET` used to poll a statement handle, which works normally. For file transfer in either direction, he needs a driver instead.

The reference adds a second limit that could affect his script: some stored procedures that return Arrow-format result sets also fail through the SQL API.